After unlinking a client from its workspace, a developer at a crossword-clue generation service assumes that old messages will become readable. He tries an access token, then a key, and gets a 404 each time.

His employer offers Enterprise Frontier Safeguards (EFS) to its customers on Claude Platform, where retrying doesn't fix a 404 on reading a message in two cases. First, no key or access token can read a message from a workspace that is or was linked to a user profile, so the past link still blocks him. Second, an access token can't read a message in the organization that carries the customers' traffic.

If the service holds the bucket, he looks there for the message's Transcript. If the client holds it, the client reviews it.